`computer_20250124` is a computer tool type that Claude Haiku 5.5 rejects with a 400 on the Claude API and Google Cloud, where `computer_toolset_20260801` replaces it. Two more request features fail on Claude Haiku 5.5. A `fallbacks` list returns a 400, since the model has no server-side fallback. A per-message effort change also returns a 400 when thinking is off.

```json
{"tools": [{"type": "computer_toolset_20260801"}]}
```